To describe how Tribe AI, a builder of AI products and agents for large enterprises, was scaling on Claude, Anthropic published a case study in the form of an interview with two of the company's leaders. One held the CTO role: Pooja Brown. The other, Jaclyn Rice Nelson, co-founded Tribe AI and serves as its CEO.